Everything in `managed_agents/example_data/`, the sample input directory for the Claude Managed Agents notebooks in Anthropic's claude-cookbooks repository, runs offline, with one exception. In `agent_log_review/`, the review itself, Part 3 of its notebook `CMA_agent_security_review.ipynb`, calls a model. The directory's mock CLIs (stand-in command-line tools) read and write local JSON instead of making network calls, and its test runners are just `python3 -c` invocations.